Code that asks the Claude API for a Claude Tag Bundle's Plugins, using the beta route `GET /v1/organizations/claude_tag/bundles/{bundle_id}/plugins`, should expect three fields in the reply. An array of strings named `plugin_ids` carries the Plugin identifiers, a string named `bundle_id` gives the Bundle's `capp_`-prefixed identifier, and `type` holds the fixed value `"bundle_plugins"`. Together these fields make up the Get Bundle Plugins return type, which is called `BetaClaudeTagBundlePlugins`.